On Friday afternoon, Marcus mocked up a rough loyalty-points screen for the bike shop chain where he runs marketing. By Monday he had two questions: where did the mockup go, and could his colleagues already see the half-finished version with placeholder copy?

Claude Design answers both. A design is saved under Artifacts, which Marcus opens from the sidebar, so he finds the loyalty screen there. Other people can't open the design until he shares it, which means Friday's draft has stayed with him.

When the screen is ready, Marcus uses Share to choose who can open the design and whether they can view, comment or edit. The people he invites need a Claude account.